As a beta offering, Enterprise Frontier Safeguards (EFS) is available to a Claude customer under that customer's agreement with Anthropic. Examples of the terms involved are the Internal use only terms, the Commercial Terms of Service (https://www.anthropic.com/legal/commercial-terms), and the Service Specific Terms (https://www.anthropic.com/legal/service-specific-terms). The three are examples of what such an agreement can include.